If Claude can't find an MCP tool that an Agent Skill tells it to use, check how the Skill's instructions name that tool. MCP is the Model Context Protocol, whose tools sit within named servers. A bare name like `bigquery_schema` doesn't say which server the tool is in, and Claude might not locate it, especially in a setup with several MCP servers available. The missing piece is the server prefix, which turns the bare name into the fully qualified `BigQuery:bigquery_schema`.